**The agent wrote some output. How do I collect it?**

*First week with a self-hosted Claude Managed Agents server. I can read the agent's text replies from the event stream, but it also produces files. What are my options for retrieving those, and do inputs travel the same way?*

There are two routes, and both work in either direction. Data reaches a session and leaves it through the sandbox's working directory or through the Files API. Your inputs go in by one of those paths, and the agent's output files come back by one of them.

How long sandbox files last is a separate matter, so check it before you rely on collecting results long after a session has run.